**List Connector Requests and Get Connector Request**

Both endpoints belong to the beta Claude API and read Connector Requests, which concern directory connectors that members of an organization have asked for.

```
GET /v1/organizations/connector_requests
GET /v1/organizations/connector_requests/{directory_connector_id}
```

List Connector Requests returns the organization's Connector Requests with the most recently requested first. Get Connector Request retrieves the organization's Connector Request for a single directory connector, which the path identifies by `directory_connector_id`.